A museum audio-guide app writes its exhibit descriptions with Claude Opus 4.5, and the developer is drawing up next year's maintenance calendar. Nothing is broken, so the question is how long the setup can be left alone.

It can't be left alone for long. On the Claude API, Claude Opus 4.5 has the status Deprecated, which means requests still succeed but Anthropic no longer recommends the model. It was released on November 24, 2025, marked deprecated on November 23, 2026, and is scheduled to retire on January 22, 2027. The calendar needs a migration finished before that retirement date. The recommended replacement is Claude Opus 5.6, so the developer should schedule time to move calls from `claude-opus-4-5-20251101` to the newer model and check the exhibit text it produces.